The session-report skill is one of Anthropic's own Claude Code plugin skills, stored at `plugins/session-report/skills/session-report/SKILL.md` in the `anthropics/claude-plugins-official` GitHub repository. It generates an explorable HTML report of Claude Code session usage, covering tokens, cache, subagents, skills and expensive prompts. Its input is the set of transcripts kept in `~/.claude/projects`. The finished report is a self-contained file, and Claude saves it to the current working directory.